Everything seemed to go fine when a QA tester added a local chat-testing plugin to Claude Code, yet the server behind it never connects. He is still in the same session where he ran the install command, and that is the cause.

The fakechat plugin needs a relaunch after installation. Its server won't connect unless Claude Code is started with the channel flag, `--channels`, pointing at the plugin. The tester exits his current session and starts a new one:

```sh
claude --channels plugin:fakechat@claude-plugins-official
```

Starting again with plain `claude` would leave out the flag, and the server would still not connect. With the flag in place, the fakechat server prints its URL, `http://localhost:8787`, to stderr on startup, and he can open that page and begin typing messages to the session.